The Invezgo connector provides Claude with fundamentals for companies listed on the Indonesia Stock Exchange (IDX). These are financial statements, key statistics and ratios, and company profiles. A corporate action calendar is also included, covering dividends, rights issues and stock splits. IDX disclosures and news belong to the same fundamentals group in the connector's Claude marketplace listing.